**`edit`, `grep`, `web_fetch` and other names a new custom tool can't use**

`edit`, `grep` and `web_fetch` are names of built-in agent tools in Claude Managed Agents (beta), along with `bash`, `read`, `write`, `glob` and `web_search`. None of them is available as the name of a new custom tool, meaning a tool that you define and your application runs. Two prefixes are ruled out for new custom tool names as well: `mcp__` and `ant__`. Claude Managed Agents answers a request that uses any such name with a 400 error.